No 5.2 model and no 5.6 model: that pattern identifies one platform's list for the beta browser and computer use SDK toolsets, which let Claude operate a browser or desktop from Python or TypeScript. Claude Fable 5.2, Mythos 5.2, Opus 5.6 and Sonnet 5.6 are absent, while Haiku 5.5, Sonnet 5 and 5.5, Opus 4.8, 5 and 5.5, Mythos 5 and 5.1, and Fable 5 and 5.1 are present. This 10-model list, four short of the Claude API's 14, belongs to Amazon Bedrock.